# Troubleshooting interactive connectors in Claude

These entries cover interactive connectors, which show a connected service's app inside a conversation on claude.ai, in the Claude desktop app, and in Claude for iOS and Android.

**The app never appears.** Open the **+** menu in the message box and confirm that the connector is on. Then repeat the request with the service's name in it.

**Several connectors could answer the same request.** Name the service you want in your message, or switch the others off in the **+** menu.

**The app shows stale information.** Asking Claude to show something else can add a new copy of the app to the conversation. The earlier copy remains in its original place and can be out of date. Move to the newest copy and work there.

**Claude uses a tool without asking.** Look at the connector's tool permissions, where every tool has a setting such as **Always allow**, **Needs approval**, or **Blocked**. Claude skips the question for tools set to **Always allow**. Tools begin at **Needs approval**, except when the connector comes with a tool already allowed. The conversation's permission mode, **Manual** or **Auto**, also matters if your message box has one.

**Claude acts on the app's messages without checking.** Normally Claude acts on a message from the app only after you allow it or send it yourself from the message box. Choosing **Always allow** for an app's messages lets Claude act on later ones unprompted. Change this under the connector's tool permissions to make Claude ask again.

**Claude still asks although the tool is always allowed.** On Team and Enterprise plans, Claude may ask before using a tool that can make changes, even at **Always allow** or in **Auto** mode, unless an admin allows it.